# Decision guide: SDK `App` class or your own `postMessage` bridge for an MCP App?

An MCP App widget runs in an iframe that Claude mounts in the conversation, and it exchanges messages with the host around it. You can manage that exchange with the `App` class from the `@modelcontextprotocol/ext-apps` SDK or with a small `postMessage` bridge of your own.

**Choose `App` for production.** It is the recommended option because it handles the full surface of requests a host can make. Setup in TypeScript is short:

```ts
import { App } from "@modelcontextprotocol/ext-apps";

const app = new App({ name: "cart-demo", version: "1.0.0" });
await app.connect();
```

**Know what a minimal bridge leaves out.** Messages also flow from the host to the widget. A bare bridge silently drops those host requests. Two examples are:

- `ping`, which checks that the widget is alive;
- `ui/resource-teardown`, the host's request that the widget clean up before unmount.

**Weigh the actual cost on Claude's hosts.** claude.ai on the web sends neither of these to widgets. Claude iOS sends `ui/resource-teardown` in one situation only, when the user navigates away from the conversation. On those two hosts, ignoring both requests costs the widget nothing.

| Situation | Choice |
|---|---|
| Shipping a production widget | `App` |
| Wanting every host request handled | `App` |
| Already running a minimal bridge on claude.ai web or Claude iOS | It loses nothing by ignoring `ping` and `ui/resource-teardown`, though `App` remains the production recommendation |

The statement about losing nothing covers claude.ai on the web and Claude iOS specifically.